Two teammates compare error messages from Claude Code. Tomás, whose plugin catalog list was left blank by an accidental save, sees this:

```text
✘ Failed to install plugin "my-plugin": Failed to load marketplace configuration: JSON Parse error: Unexpected EOF
```

Dana, who edited the same kind of file by hand, gets `Marketplace configuration file is corrupted` instead.

Both messages concern `~/.claude/plugins/known_marketplaces.json`, the registry of added plugin marketplaces, but they point to different problems. `Failed to load marketplace configuration` appears when the file exists and either can't be read or isn't valid JSON, and an empty file like Tomás's counts. `Marketplace configuration file is corrupted` appears when the JSON parses fine but its contents don't fit the registry schema. Tomás needs valid JSON in the file, while Dana needs to fix the entries that her message names.